**Design note: laying out a tool-using RAG assistant for Claude prompt caching**

The assistant calls `claude-opus-5-6` through the Claude Messages API. It has two tools, `search_documents` and `get_document`, a fixed set of instructions, and knowledge base documents supplied as retrieval-augmented generation (RAG) context. These parts change on different schedules, so the design gives each one an explicit breakpoint, written as `"cache_control": {"type": "ephemeral"}` on a block. That uses all four breakpoints.

**Breakpoint 1, tools.** The marker goes on `get_document`, the last item in the `tools` array. Marking `search_documents` as well is unnecessary, since a breakpoint on the final definition covers all of them.

**Breakpoints 2 and 3, system prompt.** The `system` parameter of `client.messages.create` in the Python SDK is a list of two text blocks, each carrying its own marker:

```python
system=[
    {
        "type": "text",
        "text": "You are a helpful research assistant...",
        "cache_control": {"type": "ephemeral"},
    },
    {
        "type": "text",
        "text": "# Knowledge Base Context...",
        "cache_control": {"type": "ephemeral"},
    },
]
```

The order is deliberate. In Claude prompt caching, a change reaches forward: it invalidates its own segment and whatever follows, but earlier segments remain valid. The instructions seldom change, so they come first. The documents follow, which lets the team swap them while the cached tools and instructions continue to be read.

**Breakpoint 4, conversation.** The text block of the final user message in `messages` carries the last marker, which caches the history incrementally as the exchange progresses. Because this segment comes after the documents, a document update also invalidates the cached conversation.